**How to run the Agent SDK hosting cookbook's Kubernetes tier locally with kind**

These steps bring up Tier 3 of the Claude Agent SDK hosting cookbook (anthropics/claude-cookbooks), send it a message and close the session.

1. Install the prerequisites. You need kind for a local Kubernetes cluster in Docker, kubectl to apply manifests and inspect the cluster, docker to build images, and `openssl` to generate the egress proxy's TLS certificate. You also need an `ANTHROPIC_API_KEY`.

2. Run the quickstart script.

```bash
cd hosting/kubernetes
export ANTHROPIC_API_KEY=sk-ant-...
./kind-quickstart.sh
```

The script builds three images, loads them into a local kind cluster, applies every manifest and port-forwards the gateway, the service that routes sessions to pods, to `localhost:8080`. It ends by printing bearer tokens for two demo tenants, `alice` and `bob`.

3. Export the token you want to use.

```bash
export ALICE_TOKEN=...   # printed by kind-quickstart.sh
```

4. Send a message. The path and body match Tiers 1 and 2, while the base URL is different and a bearer token identifying the tenant is required.

```bash
curl -N -X POST http://localhost:8080/sessions/demo/messages \
  -H "Authorization: Bearer $ALICE_TOKEN" \
  -H 'Content-Type: application/json' \
  -d '{"prompt": "What tools do you have?"}'
```

Because `demo` is a new `session_id`, this request claims a pre-started standby pod, or spawns one if the pool is empty. Later requests to `demo` reach the same pod and continue the conversation.

5. End the session through the gateway so that its mapping in Redis is cleaned up. Only the session's owner can do this.

```bash
curl -X DELETE http://localhost:8080/sessions/demo \
  -H "Authorization: Bearer $ALICE_TOKEN"
```

Running `kubectl delete pod` works too, but it leaves a stale session-to-pod-IP entry in Redis until the next request on that session returns 502.